**What "does not match any of the expected tags" means for `fallback`**

This 400 `invalid_request_error` from the Claude API points to a missing beta:

```text
messages.{i}.content.{j}: Input tag 'fallback' found using 'type' does not match any of the expected tags: {tags}
```

It appears when two things are true together. The conversation history holds a `fallback` block, which server-side fallback (beta) adds when a model refuses and another takes over. The request also lacks a `server-side-fallback` beta. Adding `server-side-fallback-2026-07-01` to the request lets the API accept the block.